**Decision guide: gaps, variations and single sources in `supplier-quote-request`**

When Claude runs the `supplier-quote-request` skill from Anthropic's Claude for Manufacturing plugin, it builds an RFQ package asking suppliers to quote a part. Plant records may be incomplete or inconsistent, and the skill prescribes a response for several such situations.

**If the part has no usage history,** say so in the request. The volume is not to be omitted.

**If a larger forecast might earn a lower price,** leave the forecast as it is. The instruction reads: "Never inflate a forecast to get a better price."

**If quality clauses differ by customer program on the same part,** show the variation and never merge the sets. The clause list is attached at its current revision, which the skill considers as important for clauses as for the drawing. Its subjects are certifications, material certs, first article inspection, PPAP submission level, certificate of conformance, right of access, change notification, retention and lot traceability. `reference/quality-clauses.md` is the file to read.

**If an element of a complete package cannot be located,** put it on the Step 7 list, which the skill describes as its most-used output. An entry gives three things: what the element is, why it matters and where it should have come from. "Material spec missing" is too vague, because an entry must be usable without further investigation. An adequate one says that no material specification was found and names the specification that the drawing's title block references but the library lacks, such as SPEC-QS-114 in the skill's example.

**If exactly one approved supplier exists,** flag it loudly, because that is the finding. According to the skill, it is usually more urgent than the package it turned up in.

After candidate suppliers are identified in Step 8, the buyer releases the package. Steps 9 to 13 then often span several conversations.